# Design note: a monitor for IP allowlist enforcement

This note describes a scheduled job that records whether an organization's IP allowlist is enforced. It calls `GET /v1/organizations/ip_allowlist` in the Claude API, a beta endpoint for Claude Enterprise and Claude Console organizations that needs the header `anthropic-beta: admin-ip-allowlist-2026-10-22`.

**What the job records.** The `enforcement` object in the response has `type: "enabled"` or `type: "disabled"`. Because the field is read-only, the job only reports it, and a person changes enforcement in the organization's settings. For an enabled list, the job also records `admin_access`:

- `any_address`: those who manage the list may open its settings page from any address.
- `listed_addresses_only`: they must open that page from an address on the list.

Both values apply where the settings page is available. The `admin_access` object belongs to the enabled form, so the job reads it only after seeing `"enabled"`.

**Where the job runs.** The job's host needs an address inside the allowed ranges. Once the list is enforced and contains a range, a request from outside it gets `403`, and `admin_access` offers no exemption for API keys, even when it is `any_address`.

**How the job handles errors.** It branches on `error.details.error_code` in the response body. The code `ip_not_in_allowed_range` (HTTP 403) shows that the list is enforced and that the request came from an unlisted or unknown address, so the alert should point to the host's address. The job reports `sandbox_egress_restricted` (HTTP 403) and `organization_type_not_supported` (HTTP 400) under their own names, and it keeps a fallback branch for the general HTTP errors that any method can return.